A developer who would like to speak instructions to a Claude Code session can do so and hear Claude reply aloud while it relays each request to that session. The screen still matters, because permission prompts and plan approvals show up there and wait for a response. Subscribers on Pro, Max, Ultra and Team plans can use this on the web, in Claude Desktop, and on Claude Mobile for iOS and Android. It is called a voice call, and it is in beta.